**Which ports should be open on this machine?**

A harbor authority's developer has installed an agent that drafts berth schedules, and the network team asks for a list of ports to expect. A self-hosted Claude Managed Agents server can open three listeners, and only the first is on by default.

| Listener | Default state | Default address |
| --- | --- | --- |
| API requests and the console webpage | On | `127.0.0.1:8400` |
| Prometheus metrics | Off | `localhost:9464` |
| Egress gateway | Off | Port 8410 on every interface |

Only the same machine can reach `127.0.0.1:8400`. Set `server.addr` to change the address and port. The console shares that address and can be turned off.

The other two open only if you turn them on. The metrics address is also limited to the same machine by default. The third serves the egress gateway, an optional proxy between sandboxes and the internet.